**When a pending `compactBeforeNextTurn()` is skipped (Anthropic TypeScript SDK)**

A compaction scheduled with `runner.compactBeforeNextTurn()` (beta `compact-2026-09-04`) does not always run. If the beta tool runner's run ends on a turn that was cut short, for example with `stop_reason: 'max_tokens'`, it is skipped with a warning when that turn has tool calls that never ran or can still be resumed. With the resumption beta, that also applies when the turn's last complete block is thinking or a server tool's call or result. It is skipped as well if `max_iterations` ends the run after a turn with tool calls, or if you `break` from the loop.